**Q: I'm porting my MCP client to the Tasks extension and can't find `tasks/result`. Did I miss it?**

You didn't miss it; it was taken out. SEP-2663, the Model Context Protocol (MCP) Tasks Extension proposal created on 2026-04-27, removes `tasks/result`, the method from the experimental `2025-11-25` tasks feature that blocked until the whole operation completed. The polling lifecycle, in which a client checks on a task handle until the result is ready, is consolidated into two methods: `tasks/get` and the new `tasks/update`. The `Task` shape itself carries the status, in-progress server-to-client requests, and the final result or error. SEP-2663 reflects the design as accepted, so base your port on the current MCP specification and its changelog.